**English git errors and faster git on Windows**

With git configured for a language other than English, certain errors in Claude Code still appear in English, whatever the platform. Windows users additionally got a speed improvement for many of the same commands. Both changes, made in release 2.1.309, concern the git commands Claude Code runs for itself.